"Focus on outcomes, not features" is a positioning principle in Anthropic's "The Complete Guide to Building Skills for Claude." The guide says the way a skill is described in its README, documentation or marketing determines whether users understand its value and actually try it. Its good example states what users accomplish and the time saved: "The ProjectHub skill enables teams to set up complete project workspaces in seconds — including pages, databases, and templates — instead of spending 30 minutes on manual setup."